**Plugin activity in the Claude organization Analytics API**

The Analytics API for Claude organizations describes plugin use with the `AnalyticsPluginActivity` object. It holds install and invocation activity for one plugin on a given day.

A request can split that activity with the `group_by[]` parameter. Under `group_by[]=user_id`, each row is one (plugin, user) cut. Under `group_by[]=rbac_group_id`, each row is one (plugin, group) cut, and under `group_by[]=product` it is one (plugin, product) cut. The row carries its cut in a flat key named `user_id`, `rbac_group_id` or `product`, and the counts in the row are scoped to that cut. Product grouping on the plugin endpoint yields only three values: `cowork`, `claude_code` and `chat_cowork_unified`.

Each of those three products has a matching plugin metrics object. `AnalyticsPluginClaudeCodeMetrics` covers a single plugin's Claude Code activity on a given day, and `AnalyticsPluginCoworkMetrics` covers its Cowork activity. Both have a field called `distinct_session_plugin_used_count`, typed as number or null. In the first object it is the number of distinct Claude Code sessions in which the plugin was invoked, and in the second it is the number of distinct Cowork sessions. The value is null on aggregated rows where a distinct count cannot be computed, so a null reports an unavailable count and not zero sessions.

The third object, `AnalyticsPluginChatCoworkUnifiedMetrics`, records a plugin's use in Cowork sessions that took place while members had Chat and Cowork unified turned on.